A sales operations manager has two needs for one internal tool. It must carry out the same dependable account actions in Zoom each time, and it must let an AI agent dig through Zoom data to find things for her team. Choosing a single Zoom product seems to shortchange one of the needs. The `choose-zoom-approach` skill in the partner-built Zoom plugin, part of Anthropic's knowledge-work-plugins repository, tells Claude to prefer a hybrid when the user needs both stable system actions and AI-driven discovery:

```
rest-api + zoom-mcp
```

Each half matches an entry in the skill's decision framework. The Zoom REST API (`rest-api`) is the primary choice for deterministic backend automation, and Zoom MCP (`zoom-mcp`) is the primary choice for AI-agent tool workflows over Zoom data. The preference for the hybrid applies when both needs are present, as they are in her case.